**Need the old cookbook code for the Linear Managed Agents bridge. Which commit?**

Use commit `a97b9a2` in anthropics/claude-cookbooks. That commit holds the last version of the Linear × Claude Managed Agents code that lived in that repository, under the folder `managed_agents/linear`. The link with the full hash is:

```
https://github.com/anthropics/claude-cookbooks/tree/a97b9a2dc300635f0c26b5e05d0b54bbe0279ee5/managed_agents/linear
```

Keep in mind that this is the version from before the move. The example now lives in anthropics/claude-quickstarts at `managed-agents/linear`. One difference is worth knowing before you run the old code: it let any Linear workspace that could reach the server install the agent.